**Q: How do I take a Claude Tag Bundle off a Slack channel? I assume that sending the request a second time returns success too.**

The second request does not succeed; a repeated detach returns 404. The endpoint is Detach Bundle in Anthropic's beta Claude Tag API, and it detaches a Bundle from a Slack channel or a Slack workspace. It acts on the Bundle Target, which is the attachment between the Bundle and that channel or workspace:

```
DELETE /v1/organizations/claude_tag/bundles/{bundle_id}/targets/{target_id}
```

If your cleanup code can issue the same detach twice, it should expect the 404 on the repeat. A Get Bundle Target request for a Bundle Target that was detached also returns 404.